**Keeping the turn after a wait fast**

When a conversation resumes after a gap, a developer may want the next reply to arrive with the same latency as a turn served from a warm prompt cache. Anthropic observed that result on Claude Sonnet 5 and Claude Opus 5 during its cache duration tests on the Claude Messages API, where pauses were inserted into an issue triage job. The configuration that preserved warm-cache latency after the pause was the 1-hour cache setting.